A freelance video editor has a clip of a home cook praising a blender. He needs to decide what words appear on screen, when each line shows, and how to keep all of it easy to read.

For this job, the UGC Video Ads Skills - Automations.app plugin in the Claude marketplace includes `ugc-caption-overlays`. UGC means user-generated content. The listing describes the skill as writing caption and text-overlay plans for UGC video ads, "including readable subtitles, accessibility, disclosure visibility and synchronized proof."

The plan therefore covers subtitles that viewers can read, accessibility, keeping any disclosure visible, and timing the proof to match the video. What the editor receives is a written plan. The plugin is instruction-only, with no built-in media generation, so he applies the captions and overlays to the clip himself.